**When the Claude for Manufacturing plugin logs an approval, does it just use whoever is signed in?**

No. The plugin's shared reply rules, kept in `shared/replies.md` and used by every skill in the plugin, say that an approval, a decision, a confirmed rate or a selection record carries the name the person gave. Five places are ruled out as a source for that name: the session account, an email address, git config, the operating-system user and a file's metadata. If a buyer approves a supplier selection while working under a colleague's login, the record shows the name the buyer stated in the conversation, and the login plays no part in it.